The Update Google-Managed Project Data Controls endpoint (beta, Claude API) accepts only credentials that identify a user or a service account. One option is an OAuth access token carrying the `org:admin` scope. The other is an organization-scoped API key that belongs to a user or service account whose organization role can update these controls; the `admin`, `owner` and `primary_owner` roles have that ability. Calling the endpoint with an Admin API key results in a `403` error.